For unfamiliar placeholders, or for checking which tools are connected, the file to consult while planning Zoom MCP work with Claude's partner-built Zoom plugin is CONNECTORS.md. For neighboring skills, the two listed as related are design-mcp-workflow and choose-zoom-approach. All three pointers come from setup-zoom-mcp, the plugin's skill for deciding when Zoom MCP is the right fit.